"Group A = below grade level" is the kind of note a teacher sees a single time in the message that hands over tiered student sheets. Whenever that closing message refers to the sheets, it calls them by group name, and the link from group to proficiency level is given just once. Claude follows this convention under `k12-lesson-differentiation`, one of the skills in Anthropic's anthropics/k12-teacher-skills repository.